**Referencing `wait` fails to restore the wait tool**

Sending `{ "type": "tool_reference", "name": "wait" }` in the Claude Messages API can leave the async wait tool unavailable if a custom tool has taken its place mid-conversation. Two repairs exist: rename the custom tool in all of its defining blocks and past calls, or, provided Claude never called it, delete the defining block. A separate withdrawal by a `tool_removal` block has to be reversed as well by adding the wait tool again. The replacement comes from a `tool_addition` block that defined a custom tool called `wait`.